Ten minutes is the point at which a platform on Claude Platform should contact its Anthropic account team if a customer's Enterprise Frontier Safeguards (EFS) status hasn't cleared after removal of the eligibility mark, since some features might still apply. Clearing usually takes seconds. The cleared state reads as `null`, or `None` in Python and Rust, `Optional.empty()` in Java, and `nil` in Ruby. The platform finds it by retrieving the user profile and reading `programs.efs`, named `Programs.Efs` in Go and C#.